An equity research associate is planning a first report on a newly covered company and wants to know how many visuals to budget time for. The initiating-coverage skill in the equity-research plugin of Anthropic's anthropics/financial-services repository settles this in Task 4, Chart Generation. The total is 25 to 35 charts. Twenty-five of them are required, and anywhere from 0 to 10 optional charts can be added on top for greater visual density and storytelling.

The count is high because Task 5, Report Assembly, embeds every chart that gets created, and the report needs about one chart for every 200-300 words. Producing only the required set gives the associate 25 files. Adding optional charts raises the total to between 26 and 35. Each file is a PNG or JPG at 300 DPI.